**Q: I supervise a law school clinic, and I'll admit I'm wary. Why would I want software writing first drafts for students who are supposed to be learning?**

The draft skill in Anthropic's legal-clinic plugin (claude-for-legal repository) states its reasoning directly. Its premise is that students spend enormous time on first drafts of documents whose educational value lies in the analysis and strategy, "not in formatting a caption or writing 'Dear Judge.'" The skill therefore builds the first draft from case notes and practice-area templates so that the student's time goes to the thinking.

The draft remains a starting point. The student still analyzes and revises it, and the professor reviews it before anything goes anywhere.